**An organization-wide starting mode**

An administrator who wants all Claude Code terminal sessions across the organization to begin in one permission mode, for example Manual, configures that in managed settings. Developers' own choices in `~/.claude/settings.json` then lose out, since for terminal sessions a managed or project default ranks above that file. Expect a possible gap with server-managed values: before one has been cached, a session can open in a different mode. The setting that carries the value is `permissions.defaultMode`.